# Review comments on a Claude apps gateway and Vertex rollout plan

A teammate's November 2026 upgrade plan for Claude Code made four assumptions. Each drew a comment.

**Plan: "We stay on `policy_mode: layered`, so the MCP list won't move."**
It will likely grow. Claude Code 2.1.321 (November 9, 2026) made managed MCP servers in the Claude apps gateway accumulate across every policy that matches, and a policy written with `match: {}` counts as well. Gateways already on layered mode serve more servers once upgraded. Please total the servers over all matching policies.

**Plan: "The custom Vertex endpoint comes from an `ANTHROPIC_*_BASE_URL` variable in the gateway's environment."**
That stopped working in 2.1.321. The gateway's Bedrock, Vertex and Foundry upstreams, meaning the providers behind the gateway, began ignoring those variables. Put the endpoint in `base_url` on the upstream.

**Plan: "Developers using Claude Code on Vertex will always get fast mode."**
Two conditions are missing. Version 2.1.322 (November 10, 2026) added fast mode on Vertex for the global, us and eu regions, so name the region in the plan. Claude Code also falls back to standard speed if Vertex refuses fast mode.

**Plan: "Every tool an MCP server publishes reaches Claude."**
Some can be dropped. A tool is left out when the API would reject its input schema, the definition of its arguments. Version 2.1.323 (November 12, 2026) improved `/mcp` to show how many of a server's tools were left out for that cause, and why. Add a look at `/mcp` to the verification steps.